Whether a scheduled session with no person attached can actually publish a dashboard has not been confirmed. That uncertainty shapes how Claude handles the overnight plant report: it looks for the `Artifact` and `ArtifactData` tools on each run, falls back if they are missing, and makes no claim that a scheduled run published anything. These rules belong to `morning-plant-pulse`, the Claude for Manufacturing plugin's scheduled chain.